# Architecture Board Questionnaire: Claude OpenTelemetry Tracing

**1. Does the feature tie us to one monitoring vendor?**
No. It rests on OpenTelemetry, a vendor-neutral standard supported by most observability platforms, so our current platform can display the traces. A trace covers one request end to end and consists of spans, each a single step such as a tool use or a model request.

**2. How much mapping work is needed?**
The Claude API and the Anthropic SDK attach attributes from the GenAI semantic conventions. Platforms supporting those conventions can recognize the spans without additional setup.

**3. Maturity and model coverage?**
The status is stable. Supported models:

| Family | Model IDs |
| --- | --- |
| Opus | claude-opus-5-6, claude-opus-5-5, claude-opus-5, claude-opus-4-8, claude-opus-4-7, claude-opus-4-6, claude-opus-4-5-20251101 |
| Sonnet | claude-sonnet-5-6, claude-sonnet-5-5, claude-sonnet-5, claude-sonnet-4-6 |
| Haiku | claude-haiku-5-5, claude-haiku-4-5-20251001 |
| Fable | claude-fable-5-2, claude-fable-5-1, claude-fable-5 |
| Mythos | claude-mythos-5-2, claude-mythos-5-1, claude-mythos-5, claude-mythos-preview |

**4. Can client-side and API-side activity be viewed together?**
Yes. Running SDK tracing and API tracing at once places a request's SDK spans and API spans in a single trace. That takes both setups plus the Admin permission, and it works only on the Claude API, Claude Platform on AWS, and Claude Models on Google Cloud (Anthropic managed).

**5. Known limits by cloud?**
Four platforms carry the stable label for the feature yet are not among those supporting API tracing: Microsoft Foundry, Amazon Bedrock, Amazon Bedrock (bedrock-runtime), and Claude Models on Google Cloud (Google managed). SDK tracing has separate platform availability, which should be checked for any workload on those four.